**We archived the deployment and the agent, yet last night's job kept going. What did we miss?**

**Answer:** Neither action touches work in progress on Claude Managed Agents (beta). The controls differ like this:

- **Pausing a deployment** stops new scheduled runs. Manual runs are still allowed.
- **Archiving a deployment** ends its schedule permanently.
- **Archiving an agent** does not stop that agent's running sessions.

With both pausing and archiving a deployment, sessions that are already running keep running. To halt one, send the `user.interrupt` event to that session. Next time you want only a temporary break in the schedule, pause the deployment, because archiving it is permanent.